**A helper getter has to stay `public`, but it isn't a tool parameter**

*Other code in my app calls `getCacheKey()` on my tool class, so I can't lower its visibility. How do I leave it out of the schema that the Anthropic Java SDK generates?*

Annotate it with `@JsonIgnore`. That annotation excludes a `public` field or getter method from the JSON schema generated for the tool's parameters, so you don't have to change the member's visibility.

```java
@JsonClassDescription("Get the weather in a given location")
static class GetWeather {

    public String location;

    @JsonIgnore
    public String getCacheKey() {
        return "weather:" + location;
    }
}
```

The same annotation works on a `public` field. Add the class as usual with `addTool(GetWeather.class)` on the builder of the beta `MessageCreateParams` class.